**Q: Which role do I use to hand my function's output back to Claude? I assumed it belongs in an assistant message, since Claude asked for it.**

It goes in a user turn. With the Claude API, a tool result is a `tool_result` content block inside a message whose role is `"user"`. Its `tool_use_id` is the `id` of the `tool_use` block in which Claude requested the tool. In Python, with Claude Sonnet 5.5:

```python
import json

tool_block = [b for b in response.content if b.type == "tool_use"][0]
tool_result = {"temperature": 60, "condition": "Foggy"}  # your tool's output

tool_result_turn = {
    "role": "user",
    "content": [{
        "type": "tool_result",
        "tool_use_id": tool_block.id,
        "content": json.dumps(tool_result),
    }],
}
```

`json.dumps` turns the output into a string for `content`. Place this turn after the assistant turn containing `response.content`. If extended thinking is on, that assistant turn must include its thinking blocks unchanged.